A credential can keep authenticating Claude API requests long after everyone who configured it has moved on, if nothing links it to an owner. On Claude Platform, that describes the legacy workspace key, a Developer API key that belongs to the workspace it was created in and represents neither a person nor a service account. Archiving that workspace ends it, but staff turnover leaves it working. Better security and better observability are the two stated benefits of moving an integration off this key type.